`POST /v1/organizations/rbac_groups` creates a group in a Claude Enterprise (claude.ai) enterprise through the Admin API. The request supplies a `name` of 1–255 characters, and the new group has no roles and no members. The Enterprise Admin API key must carry the `write:rbac_groups` scope. In the Python SDK the call is `client.beta.organization.rbac_groups.create`:

```python
client = anthropic.Anthropic()

group = client.beta.organization.rbac_groups.create(name="Engineering")

print(f"id: {group.id}")
print(f"name: {group.name}")
```